**How to begin a multi-segment video with the QuickDesign skill**

QuickDesign is a command-line tool for generating AI images and videos, and Seedance 2.0 is among the video models it lists. Its skill in the anthropics/claude-plugins-community repository includes a reference file, `narrative-arc.md`, that tells Claude how to plan a video made of several separately prompted segments. These are the opening steps.

**Step 1: Write the story before any prompt.** Claude first gives each segment a one-line beat, meaning a short statement of what happens in that part of the story. The file's sample reads: "Seg 1: pointing at the panda. Seg 2: hand drops, turns to camera. Seg 3: smiles, slight wave." The three lines follow the open, reveal and close pattern that the file recommends.

**Step 2: Put the beats in front of the user.** The storyline goes into the plan summary that the user sees ahead of generation. At that point the user can okay the arc or send it in another direction, before generation burns credit.

**Step 3: Turn each beat into a single action line.** An action line is the sentence in a prompt that prescribes what the subject does. Every segment's prompt gets ONE of them. It names the beat and has to be concrete enough that Seedance can render it. The file notes that timestamps help and gives the fragment "around the third second she lowers her hand…" as an illustration.

The order has a stated reason. According to `narrative-arc.md`, three independent micro-actions give Seedance no through-line and produce random gestures, so Claude picks one arc and makes each action line advance it.